`/firetiger:investigate` starts a structured diagnosis session in Claude Code. It belongs to the Firetiger plugin, which links Claude Code to Firetiger's MCP-powered observability platform. The session is meant for systematically tracking down problems, and the plugin's listing names three of them: error spikes, latency regressions and missing data.

```
/firetiger:investigate
```